**Does any failed trigger put a Claude Managed Agents deployment on hold, or only certain ones?**

Only certain ones. With scheduled deployments (beta, header `managed-agents-2026-04-01`), which start an agent session on a cron schedule, the failed run's `error.type` decides what happens next:

| `error.type` | Effect on the deployment |
|---|---|
| `agent_archived_error` (a subagent was archived) | Paused |
| `environment_archived_error` | Paused |
| `vault_archived_error` | Paused |
| `vault_not_found_error` | Paused |
| `session_creation_rejected_error` (the run can't have async tools) | Not paused |
| `session_rate_limited_error` | No retry; the schedule tries again at the next occurrence |

The four pausing errors need a fix on your side followed by an unpause. The last two leave the schedule running, so look for them in the deployment run records, which are written for every trigger attempt.